Kenji freelances across several client codebases and keeps a sticky note with two lines he pastes into the terminal before every Claude Code run. He would like to throw the note away.

Claude Code can take environment variables from a `settings.json` file. They go under a key named `env`, as name and value pairs. Kenji looks for `~/.claude/settings.json`, the file that applies to him in every project, and finds that it is missing. He simply creates it with this content:

```json
{
  "env": {
    "API_TIMEOUT_MS": "1200000",
    "BASH_DEFAULT_TIMEOUT_MS": "300000"
  }
}
```

Because Claude Code reads these entries directly from the file, they take effect however he launches `claude`, and they apply on every run.